`keybindingFlavor` is a deprecated Claude Code setting in the interface and terminal group, and it has no effect. Whatever value it is given, the word-editing shortcuts always follow readline conventions. Its scope is any settings file (user, project, local, or managed), but placing it in one of them does not alter those shortcuts.